The road trip planner quickstart in `anthropics/claude-quickstarts` requires Node 20 or later, `jq`, and version 2.0 or later of the `ant` CLI. It also needs Anthropic auth for an organization with Claude Managed Agents access, either `ant auth login` once or an API key from platform.claude.com. Two free vendor keys complete the list: a National Park Service API key, emailed instantly, and a free-tier Windy Point Forecast API key. The CLI installs with:

```bash
brew install anthropics/tap/ant
```